**Q: Can someone give me the click path for applying to Anthropic from a software vendor's link? Just the order, please.**

The link opens the Verification Portal, Anthropic's site for applying to programs. There are four actions:

1. Sign in to your company's Claude organization.
2. Click **Link profile**, which ties that organization to your user profile at the vendor.
3. Among the programs offered, open **Enterprise Frontier Safeguards** (EFS, in beta) and start the application.
4. Follow the prompts.

You need the Organization Admin role in that organization and in any organization already linked to it in the portal, plus a work email sign-in on your company's domain. An individual account can't apply. A company that Anthropic already approved links its organization and skips the application.